To get a side pane for Abo Fles next to the chat, a user adds the plugin called Abo Fles Pane, which appears in the Claude marketplace. One condition applies: the Abo Fles plugin itself is required. The marketplace entry states the relationship in these words: "Companion of the Abo Fles plugin, which it needs." Someone who has only the pane plugin is therefore missing the plugin that it depends on.